Tool input written by Claude can contain keys that the model it is parsed into does not declare. In the Anthropic SDK for Python those extra keys stay on the parsed object, and a reviewer should not raise that as an issue. What a reviewer should raise, as Important, is code that drops the undeclared keys from the tool input. Both instructions sit under "This repository's own rules" in REVIEW.md of anthropics/anthropic-sdk-python.